The Chamelio connector for Claude runs every one of its tools as the signed-in Chamelio user. Chamelio's listing on the Claude marketplace also sets a limit on what the connector does to contracts, stating: "The connector never approves, signs, edits or deletes contracts." Chamelio is a platform for in-house legal teams.